**What's the bare minimum a first working version on the Zoom Video SDK needs?**

For a Video SDK MVP (minimum viable product), the Zoom plugin's Video SDK runbook in Anthropic's `knowledge-work-plugins` repository requires three things. The first is a Video SDK JWT, the token that the runbook says must be generated server-side. The second is a call to `client.join(topic, ...)`, which joins by topic. The third is the media stream lifecycle, in which `getMediaStream()` follows `join()` and `startAudio()` / `startVideo()` come after that. The runbook states this requirement in its wrong-path detector, which separates the Video SDK flow from the REST/Meeting SDK path.